Every Monday, Daniel pastes last week's audit notes into a new agent prompt so that it remembers what it already flagged. He would like the memory to carry over without pasting, and he wants a smaller spending limit on the shorter repeat runs.

Resumed sessions in the Claude Agent SDK for Python fit this job, because a resumed run begins with the earlier findings and everything the agent read already loaded. The Claude Cookbook's scheduled repository reviewer drives both choices from one value:

```python
FIRST_RUN_BUDGET_USD = 0.25
FOLLOW_UP_BUDGET_USD = 0.20

options = ClaudeAgentOptions(
    max_budget_usd=FOLLOW_UP_BUDGET_USD if resume_session_id else FIRST_RUN_BUDGET_USD,
    resume=resume_session_id,
)
```

On a cold run, the first full review, `resume_session_id` is `None` and the 0.25 cap applies. On a follow-up it holds the persisted `session_id` from the previous run's `ResultMessage`, and the cap is 0.20. A run stops once spend has already exceeded the budget, so a cycle can end over the cap.